If a webhook carried a complete copy of a session, a retried delivery could show that session as it looked earlier rather than as it is now. Claude Managed Agents (beta) sidesteps this problem, and keeps deliveries compact, by leaving the object out. What arrives is just the event's `type` and `id`, and fetching the object directly through a `GET` request is the receiver's job.